**Designing reliable Claude Code subagents**

Reliable Claude Code subagents are designed with three elements: structured output formats, obstacle reporting, and limited tool access. A subagent is an isolated assistant that works on a delegated task in its own context window and returns a summary. The three elements address the shape of what it returns, the reporting of obstacles it meets, and the range of tools it can use.